Async tools on the Claude Messages API, which let a slow custom tool call get a `"running"` result first and its outcome later, have limits in combination with five other features. Those are the `thread` field, server tools, the MCP connector, programmatic tool calling and server-side fallback. Their status differs from that of batch processing and compaction on demand, with which async tools aren't available at all.